A language-practice app on Claude Haiku 5.5 adds a reminder to each turn and strips it on the next request. The developer tried this once, got a normal reply, and concluded that the pattern is safe.

One result promises nothing about later requests. Stripping the reminder edits history, which fails the preserved-thinking check that matches replayed `thinking` blocks to the conversation that produced them. On Claude Fable 5.1, Claude Opus 5.5, Claude Sonnet 5.5 and Claude Haiku 5.5, with `prefix_mismatch_behavior` unset, a failing request might or might not get a 400.

She has three routes. She can go append-only and leave everything already sent unchanged. She can set `prefix_mismatch_behavior`, one of the controls in the `thinking-binding-controls-2026-08-01` beta, which opts the request in to enforcement. If she does neither, the app must handle both cases: the 400 and no error.